Flashcards for Spanish seem better after the latest prompt change, while a tester suspects the Japanese ones slipped. The flashcard generator runs on the Claude API, and its eval cases carry the language as their first tag. The overall mean from the hillclimb (rounds of changes, each producing a scored variant) cannot settle the question.

The per-case table of an extra results page can. In Claude Platform's hillclimb workflow, this static HTML page beyond `report.html` has a table with one row per case, every variant's score side by side, and rises and falls marked. The table is either sortable or grouped by `tags[0]`, the case's first tag, with a mean per group. Grouping gives the flashcard team one mean per language. Per-case scores come from `trajectory/scores.tsv`, which the report builder writes.